How does a script empty a workspace whose removal keeps failing with 409? A developer at a construction firm faces this with a finished bridge job, a classic project in Claude Enterprise that still has chats attached. A first attempt to list them sent only the project ID.

In the Compliance API, the `project_ids[]` filter on List chats requires at least one `user_ids[]` value. The user IDs come from List organization users. The sequence is:

1. Enumerate user IDs with List organization users.
2. List the project's chats: `GET /v1/compliance/apps/chats?user_ids[]={user_id}&project_ids[]={project_id}`.
3. Delete each chat with `DELETE /v1/compliance/apps/chats/{claude_chat_id}`, or move it out of the project from claude.ai.
4. Retry Delete project.

Listing needs `read:compliance_user_data`, and deleting needs `delete:compliance_user_data`. A chat deleted this way cannot be restored, so a site manager's chat that is still useful should be moved out of the project.